Halfway through a long afternoon of coding, Jonas, who pays for a subscription, wants to know how close he is to his plan's cap. His teammate Ines cares about a different number: what the current session has cost.

Claude Code has a command suited to each of them. Version 2.1.326 (November 16, 2026) changed `/usage` in fullscreen mode to show plan limit bars before session cost for subscribers, while `/cost` still started with cost. Jonas, a subscriber working in fullscreen mode, types `/usage` and finds the limit bars first, with session cost after them. Ines types `/cost` and sees cost at the start, as before. The reordering was described for subscribers in fullscreen mode, so those are the two conditions under which Jonas should expect the bars to lead.